**To fetch one particular version of a skill in the Claude API, I have to hit the `/content` URL, right?**

No. The `/content` URL belongs to Download Skill Version Content, which downloads a version's content as a zip archive. Retrieving a single skill version in the Claude platform's beta Skills API is its own operation, Get Skill Version, and its path stops at the version:

```
GET /v1/skills/{skill_id}/versions/{version}
```

Two placeholders need values: `{skill_id}` for the skill and `{version}` for the version to retrieve. The same path also serves Delete Skill Version when the method is `DELETE`, so use `GET` when you want to retrieve the version.